One question settles the endpoint choice for Claude on Amazon Bedrock's `bedrock-runtime`: must the data be routed through particular geographic regions? If data residency or compliance requirements say yes, the answer is a regional (CRIS) endpoint, which guarantees that routing. If residency is flexible, the priority shifts to uptime, and requests do best when Bedrock can move them to whichever regions have capacity available. That dynamic behavior belongs to the global endpoint, the recommended option in such cases.